**Why an MCP request has to stand alone**

Two requests reach a Model Context Protocol (MCP) server over one connection, one after the other. Under the 2026-07-28 specification, the server treats the second on its own terms and should draw no state from the first, even though both used the same connection or stream. Whatever the server needs in order to process the second request travels inside that request. This independent, per-request processing is why MCP 2026-07-28 is described as a stateless protocol.